Deep in a genealogy site's codebase sits a job that writes short family biographies. Nobody has opened it in ages, and it stops working when the rest of the site upgrades its Claude library. The job assembles one long string around two imported constants and asks for a continuation.

This is legacy text-completion code: `completions.create` with the turn markers `HUMAN_PROMPT` and `AI_PROMPT`. It does not work on the `anthropic` Python SDK 1.x, which removed long-deprecated surface. The job has to be rewritten against the Messages API. A search finds the affected lines:

```bash
grep -rnE "completions\.create|HUMAN_PROMPT|AI_PROMPT" .
```

One part of the port is not mechanical. Which model the rewritten calls use is a decision for the project owner, so whoever does the port should raise that choice explicitly.